An installation helper needs numbered steps, but its system prompt was copied from a report-writing tool and still contains rules against bullets and numbering. The fix is to delete those anti-list rules. This matters in particular on Claude Sonnet 5.6, a model that follows formatting instructions very closely, so a strict prompt can suppress the list structure that the content calls for.